**Q: We build on the Agent SDK, not Claude Code shell hooks. Is anthropics/cwc-long-running-agents any use to us, and where would we start?**

For Agent SDK users the repo is a pattern reference: its shell hooks translate one-to-one to `PreToolUse`/`Stop` callbacks. The README suggests two ways to start. To scaffold an SDK agent from inside Claude Code, install the `agent-sdk-dev` plugin from anthropics/claude-plugins-official and ask Claude to build an agent that implements whichever of the repo's primitives you want. For a hand-written starting point, it points to the autonomous-coding quickstart in anthropics/claude-quickstarts or to the curriculum in anthropics/agent-sdk-workshop.